Business teams stopped having to wait in IT's queue once employees had an environment for publishing and hosting their own applications. That environment was part of the company-wide Claude rollout at World Wide Technology (WWT), described in Anthropic's case study. Engineers had begun in February 2026, and everyone else followed in April, when a workforce AI summit put Claude Cowork, Claude Code and Claude's premium models in the hands of every WWT employee.